Sometimes a token refresh that used to work starts failing for one user of an app built on the Sign in with Claude beta. One refresh error has a two-part response: consider the person signed out, then route them to a fresh sign-in that asks for offline access (permission for the app to keep its access). The error code that calls for this handling is `invalid_grant`. Other refresh errors are covered separately in Anthropic's sign-in errors reference.